Getting the DevExpress Report Viewer and Report Designer into an ASP.NET Core MVC or Razor Pages application is the job of one skill in the Dx Reporting plugin for Claude. Its description mentions setting up `Program.cs` with `AddDevExpressControls` and `ConfigureReportingServices` as well as registering client assets. Among the plugin's six skills, the one written for this work is `devexpress-reports-aspnetcore`.